Three things can erase a speed gain after a workload moves down the Claude lineup. The new model may produce several times the tokens. It may take more calls to reach the end of the task. Or it may think before producing output, so the user waits longer for the first visible text despite an earlier first token. These are the known ways in which a smaller Claude model, which usually wins on time to first token (TTFT) and on output speed, loses its lead on the Claude API.